A university help desk takes student questions in Zoom Team Chat. Its supervisor, Adaeze, wants a tool that puts an emoji on a question once someone picks it up, flags it unread again if it needs a second look, and pulls the thread of discussion around it.

Each of those actions has its own sub-path beneath a message in the Zoom Team Chat API:

```
PATCH /chat/users/{userId}/messages/{messageId}/emoji_reactions   reactMessage
PATCH /chat/users/{userId}/messages/{messageId}/status            markMessage
GET   /chat/users/{userId}/messages/{messageId}/thread            retrieveThread
```

`reactMessage` reacts to a chat message, `markMessage` marks it read or unread, and `retrieveThread` retrieves a thread. The two actions that change something use PATCH, while the thread is fetched with GET. All three are listed under Chat Messages in the Zoom plugin for Claude's `team-chat.md` inventory, with base URL `https://api.zoom.us/v2`.